**Why a slow import is cut off on one machine**

Tomás, a data engineer, has Claude Code run a script that loads a large dataset. On a shared build machine the script keeps stopping partway, and the stop always comes after the same length of time.

The cause is how Claude Code treats a Bash command that reaches its timeout before finishing. Claude Code can move such a command to the background, where it continues executing. That only works while background commands are available. If they were turned off with the environment variable `CLAUDE_CODE_DISABLE_BACKGROUND_TASKS`, or by starting Claude Code in bare mode, the command stops at its timeout.

Tomás should check whether the shared machine sets that variable or launches Claude Code in bare mode. If background commands have to stay off there, he can change the timeout itself by setting the Bash timeout environment variables.